After twenty minutes of searching his AWS account, the developer of a pottery studio's newsletter writer still can't find where his Claude workspace keeps its data. The workspace uses a Claude model that requires 30-day data retention, and he never changed its storage settings.

The data isn't in his account. For Claude models that require 30-day data retention, the default is the **Anthropic managed** card in the Claude Console. Workspaces on that card use Anthropic-managed storage, which is storage that Anthropic runs.

Such a workspace isn't on Enterprise Frontier Safeguards (EFS, in beta), because Anthropic stores encrypted copies of its prompts and responses. EFS, available to eligible organizations, requires customer-owned storage, a bucket in the organization's own cloud account. An EFS-eligible workspace that stays on Anthropic-managed storage can use Enterprise Data Controls instead: a customer-managed key and, on Claude Platform, turning off Anthropic Human Review.